Sometimes a Claude API Message Batch is no longer wanted after submission, for example when a developer notices that the prompts were wrong. Stopping it from Ruby takes one call and the batch ID that came back at creation. The Ruby SDK method for this is `cancel`, called on `client.messages.batches`.

```ruby
batch_id = batch.id # saved when the batch was created
client.messages.batches.cancel(batch_id)
```